**Q: I've been assuming that Claude is text-only, so I planned a second tool for moderating uploaded photos. Is that necessary?**

That assumption is mistaken. Claude has multimodal capabilities, meaning that it works with more than one type of media, and for content moderation it can analyze and interpret both text and images.

This is most useful in environments where different media types need to be evaluated together, such as a post that combines written text with a photo. Handling both makes Claude a versatile tool for comprehensive moderation of user-generated content. A need for multimodal support is one of the key indicators for choosing Claude over a traditional machine learning or rules-based moderation approach.